Management at a bus-tour company has chosen Claude Models on Google Cloud (Anthropic managed) for its Java itinerary writer. The engineer sees two library names that could plausibly apply and wants to know which belongs in the build.

For Claude Models on Google Cloud (Anthropic managed), the matching artifact of the Anthropic Java SDK is `anthropic-java-google-cloud`. It is in beta. It supplements the core library and does not replace it, so the build lists both at one version:

| Artifact | Version |
|---|---|
| `anthropic-java` | `3.24.0` |
| `anthropic-java-google-cloud` (beta) | `3.24.0` |

The other name, `anthropic-java-vertex`, is a separate cloud artifact. A project targeting Vertex adds it the same way, beside `anthropic-java` at the same version. If the itinerary writer's code needs `GoogleCredentials`, that class is in `com.google.auth.oauth2`.